Session creation in Claude Managed Agents (beta) does not validate connectivity or credentials for Model Context Protocol (MCP) servers. It does check the host of every declared server against the environment's networking configuration. If a server turns out to be unreachable, or rejects the credential that was supplied, the session starts anyway and you can still interact with it.